**Q: A client left us, and their Bedrock project and user profile are sitting idle. Can I reassign those to a new client for Enterprise Frontier Safeguards instead of making fresh ones?**

No. A project or user profile must never be reused for another end customer. Under Enterprise Frontier Safeguards (EFS) on Amazon Bedrock, each end customer is isolated in a project of their own, linked to the user profile that identifies them to Anthropic. Give the new client a new profile, then create a project for them alone with the AWS CLI:

```bash
aws bedrock create-project \
  --name example-co \
  --data-retention mode=aws_review \
  --region us-east-1
```

From the response, keep the project's ID and its ARN, because the steps that link the project to the profile use them.